**Writing docs for our support agents, who want to know when Claude assigns a new ticket. What do I tell them?**

The answer depends on which integration you built. If your service is push-based, the support ticket system sends it a webhook event, and classification and routing follow once that event arrives. If it is pull-based, your code collects the latest tickets on a set schedule, and routing takes place at pull time. For agents, the practical difference is what a ticket waits on: the webhook event in the first case, the next scheduled pull in the second. A pull frequency that is too low might make routing overly slow.